`application/octet-stream` is the content type that the Anthropic TypeScript SDK sends for a file upload that has no type, such as a stream. Otherwise the type comes from one of two places: the `type` you set in `toFile()` or `new File()`, or the type already carried by a `File` or `Response` that you pass directly.

```typescript
await client.files.upload({
  file: new File(["my bytes"], "file.txt", { type: "text/plain" })
});
```

This upload reaches the Claude API as `text/plain`.